The assignment-coach skill is one of the five study-coaching skills in the Studytote plugin for Claude. As the plugin's marketplace listing describes it, the skill helps a student understand an assignment or homework task, its rubric and how to plan it, without doing the work for them. It is intended for moments when a student asks about a specific piece of work, such as an assignment, an essay or a lab report.